**Answers got faster but sloppier after a prompt edit**

*We appended "Answer directly without deliberating." to every user message. Speed improved, yet some calculations are now wrong. Related? We're on Claude Sonnet 5.6.*

Very likely. Adaptive thinking lets Claude judge whether reasoning would improve an answer, and asking it to think less can lower quality on tasks that need that reasoning. On Claude Sonnet 5.6 in particular, requesting a direct answer can cause mistakes in multistep calculations. To reduce that model's thinking, begin the conversation with the system prompt text from its prompting guide instead.

Whichever approach you try, run the same requests with and without it and compare answer quality alongside latency, so that a drop on harder tasks shows up before release.